**Version and beta headers for creating a memory on Google Cloud**

*We call Create a Memory on more than one platform and want shared header config. Does Google Cloud need its own version or beta strings?*

It uses the same ones. Anthropic's Create a Memory example for Google Cloud (Anthropic managed) sends these headers:

```bash
-H 'Content-Type: application/json' \
-H 'anthropic-version: 2026-10-21' \
-H 'anthropic-beta: agent-memory-2026-07-22'
```

The `anthropic-version` value `2026-10-21` and the `anthropic-beta` value `agent-memory-2026-07-22` match those in the examples for the direct Claude API and for Claude Platform on AWS, so these lines can be shared across all three. Authentication is what you need to keep separate: the Google Cloud example adds an `Authorization: Bearer` header holding a token from `gcloud auth application-default print-access-token`.